**`permissions.disableAutoMode`**

`permissions.disableAutoMode`, set to `"disable"` in managed settings, removes auto mode from an organization's Claude Code terminal sessions. Auto mode is the permission mode where a classifier model reviews actions in place of the user.

```json
{
  "permissions": {
    "disableAutoMode": "disable"
  }
}
```

A managed `permissions.defaultMode` isn't a substitute. It only chooses where sessions start, and developers remain able to switch to auto mode afterward.